Marisol runs with a Fitbit on weekdays and records weekend hikes in Samsung Health. To ask Claude about her month, she has been typing numbers from both apps into the chat by hand.

Claude for Android can read those numbers itself through Health Connect, Android's centralized platform for health and fitness data. Health Connect aggregates information from fitness apps and wearables such as Fitbit, Samsung Health, and Google Fit into a single, secure location. Because Claude reads through it, Claude can see data from any app Marisol has connected there. She connects both apps to Health Connect, asks Claude about her activity, and grants access when prompted.

The health features are in beta on Pro, Max, and Ultra plans only, require Android 14 or later, and are limited to users in the US. Claude isn't a medical device and can't provide medical guidance.